Reading a file's expiry from the Claude Files API in Java is best done through `client.files()` with no beta header, an option available from Claude Java SDK 2.56.0 onward. There, `expiresAt()` on the `FileMetadata` result gives an `Optional`, empty when the file has no expiry. The reason to leave the header off is that it changes the response: requests sending `files-api-2025-04-14` get the expiry value back only when one is set.

```java
// meta is a FileMetadata from client.files().upload(...), sent with no beta header
System.out.println(meta.id() + " " + meta.expiresAt());
```